**Spotting a runaway `/loop` task in Claude Code**

To find out which `/loop` task has been running too often or consuming many tokens, a Claude Code user can compare each loop's run count, last run, tokens per run and overall token total. Release 2.1.243, published on August 25, 2026, gathered those numbers in one place, the Loops breakdown that the `/usage` command displays.